**Accept or fix: judging route entries for a Claude Enterprise MCP tunnel**

A route maps a name to the internal URL of a server that the tunnel stack's proxy forwards to. In a Helm install, routes live under `gateway.config.routes` in `values.yaml`, and the stack needs one or more. Each candidate below gets a verdict.

| Entry | Verdict | Reason |
| --- | --- | --- |
| `search: http://10.0.12.7:9000` | Accept | The name is valid, and the URL is `scheme://host:port`. |
| `Team_Wiki: http://wiki.example.corp:8080` | Fix | Names allow only lowercase letters, digits, and hyphens. |
| `docs: http://docs-mcp.example.corp:8080/mcp` | Fix | The URL must end at the port, without a path. |
| `docs: http://docs-mcp.example.corp` | Fix | The port is missing. |
| `crm-2: https://crm.example.corp:8443` | Accept with a condition | The proxy settings also need `include_system_cas` or a mounted `ca_file`. |

Correct syntax is only the first test. The target has to be an MCP server that requires OAuth, so a well-formed route to a server without OAuth should be removed. One other kind of target is allowed: the authorization server of those MCP servers, when sign-in needs it. OAuth sign-in through the tunnel calls for that extra route if the authorization server sits inside your network, or if its source-IP allowlist blocks Anthropic.

After the routes are settled, add an `upstream` key next to `routes`, with an `allowed_ips` list beneath it. As a defense against server-side request forgery, fill the list with the tightest IPv4 ranges that still include every server you route to. The list takes the place of the default private ranges and does not extend them, so check it again whenever a route is added.